The file naming convention in the applying-brand-guidelines skill's sample REFERENCE.md, from Anthropic's claude-cookbooks repository, joins a date, a document type, a version and a status with underscores, followed by the file extension:

```
YYYY-MM-DD_DocumentType_Version_Status.ext
```

The example names given for the fictional Acme Corporation use the status values DRAFT, FINAL and APPROVED, as in `2025-01-15_BudgetAnalysis_v1_DRAFT.xlsx` for a spreadsheet at version 1.